**Q: How often should I rotate the key behind my Claude `ant` CLI sign-in? Same question for Workload Identity Federation.**

Neither has a key to rotate. For Claude Console organizations, three authentication methods work without keys: CLI sign-in (the `ant` tool on your own computer), Workload Identity Federation (CI, servers or clusters with an identity provider) and App Attest (iOS and macOS apps).

Each of them gives your code a short-lived access token that is valid for one workspace in your organization. You never create a key for them, you never copy one into a config file, and no rotation task exists.

The method where you do create a secret and send it with each Claude API request is the Developer API key, used on servers lacking an identity provider or in tools that request a key.